A one-line change broke the progress display of a crowdfunding-page monitor on `claude-fable-5`. The Python developer added streaming so that browser actions could begin sooner, and the loop body that printed each message's content stopped working.

The cause is how the SDK tool runner behaves with streaming on. The tool runner drives the agentic loop for the browser and computer toolsets, which are in beta in the Python and TypeScript SDKs. Once it's given `stream=True` (TypeScript: `stream: true`), every pass through the loop over the runner yields a stream where it used to yield a message. Her loop body has to be rewritten to handle a stream.

Streaming is one of two settings for early start, the mode in which a call can begin before the response ends. The other is `run_tools_eagerly=True` (TypeScript: `runToolsEagerly: true`).